A developer who wants a plugin to appear in the Claude directory now has a dedicated place to send it, provided the developer is on a paid Claude plan. That place is the new submission portal from Anthropic. The company's changelog states the eligibility directly: "Developers on paid Claude plans can now submit plugins to the Claude directory through a new submission portal."